**`inferenceBedrockSsoRoleName` in Claude Desktop on 3P**

`inferenceBedrockSsoRoleName` is a string configuration key for Claude Desktop on 3P (third-party inference) with Amazon Bedrock, labeled **AWS SSO role name** and available since version 1.6259.0. Its value names the IAM Identity Center permission set that lets users run Claude in the AWS account whose 12-digit ID is set in `inferenceBedrockSsoAccountId`. The key belongs to in-app AWS sign-in and is set together with `inferenceBedrockSsoStartUrl`, `inferenceBedrockSsoRegion` and the account ID. An example value is `BedrockInference`.